**A handover conversation about automating Claude Tag Bundle repositories**

Priya was taking over a pipeline that updates Claude Tag Bundles, the objects that give Claude GitHub repository access wherever they are attached in Slack. The pipeline calls the Claude Tag API, which is in beta for Claude Enterprise organizations only. Marco had built it.

"The config file names a write access list and a read-only list for each Bundle," she said. "Is the file always what's live?"

"Only until someone edits a Bundle in claude.ai," Marco answered. "The lists can't be locked. If a person changes them after our run, their version overrides what the pipeline wrote."

She scrolled down. "One Bundle is commented out, with a note that says claude.ai only."

"That's one of the Bundles the API can't change. Any edit to it, repositories included, has to happen in claude.ai, so the pipeline skips it."

"Our sister company asked to copy the pipeline so they can grant new repositories to teams. They store their data outside the US."

Marco shook his head. "Storing data outside the US puts them among the organizations with restricted changes, and those organizations can't add repositories to a Bundle. Tell them about the wildcard case as well. To take one repository out from under an `owner/*` entry such as `acme-labs/*`, you replace the entry with the repositories you want to keep. That replacement counts as adding, so they can't do it."

Priya added three lines to the README: claude.ai edits can override a run, some Bundles stay out of the pipeline, and restricted organizations can't add.